**Changing a Claude Approvals policy file**

Claude Approvals evaluates a pull request that edits a policy file, such as `.claude/approvals.yml`, with the rules currently on the default branch, not with the proposed ones. After the change merges, new pull requests get the new rules. Pull requests that were already open get them starting with their next evaluation. One delay is possible: Approvals can keep reading the earlier copy of the file for a few minutes more.